**How to purge a leaked secret from an organization plugin in Claude**

On Team and Enterprise plans, Owners and Primary Owners distribute plugins through organization marketplaces, managed in Organization settings > Plugins & skills. On Enterprise plans, members whose custom role includes managing the organization's libraries can do so too. Every version of a plugin is kept, so uploading a corrected version or reverting to an older one leaves an unwanted file readable in the history. The file goes away only when you delete the plugin and add it again.

**Step zero:** if the file held a password or key, change that credential first. People may already have a copy.

**Manual marketplace (plugins uploaded as ZIP files)**

1. Open the "Inventory" tab in Organization settings > Plugins & skills and delete the plugin.
2. Upload the fixed plugin.
3. Set its access again. Until you do, it uses the marketplace's default access.

**Synced marketplace (connected to a GitHub or GitLab repository)**

1. Take the plugin's entry out of `marketplace.json` and sync.
2. Confirm that the plugin has disappeared from the "Inventory" tab.
3. Add the fixed plugin back and sync a second time.

One exception applies to synced marketplaces. When the plugin is the only one in the marketplace, select "Delete source" instead, then connect the fixed repository and set access again.

**When deletion has to wait**

Set the plugin's installation preference to "Not available" for everyone, including any groups that have their own setting (group-level access exists on Enterprise plans). Members stop seeing the plugin, but nothing is deleted, so the steps above still have to be done.